For months, a bike-rental company's Go server has reached Claude through HTTP code that one developer wrote by hand, with homemade structs for every request and reply. She is tired of maintaining it and wants a ready-made library.

The Claude API Go SDK is that library: it supports the Claude API from Go, with request and response types already defined, such as `anthropic.MessageNewParams` and `anthropic.TextBlock`. One command adds it to the project:

```bash
go get github.com/anthropics/anthropic-sdk-go/v2
```

The path should be typed exactly as shown, including the `/v2` at the end. Her source files then import the same path, `"github.com/anthropics/anthropic-sdk-go/v2"`, and she can replace the hand-written HTTP layer with a client made by `anthropic.NewClient()`.